**Q: MCP tunnel stack for Claude Enterprise, installed with Helm. What should I alert on for cert renewal?**

Alert on failed Jobs of the `mcp-tunnel-cert-renew` CronJob. On a Helm install, that Kubernetes CronJob runs the daily renewal of the tunnel's server certificate, signing a new one with the install's certificate authority (CA) when 30 days or less remain.

The name assumes the install is called `mcp-tunnel`. With another install name, use yours in place of `mcp-tunnel`. This renewal applies to the setup token and **Your own CA** options; with your own server certificate, you renew it yourself. The alert matters because the expiry warning on the tunnel's page in claude.ai never covers the server certificate.